Any session that began after the backup was taken loses its `/workspace` files for good when you restore a self-hosted Claude Managed Agents database, unless you copied them out first. The loss happens at one specific point, when the sandboxes are started. An operator might assume that a setting switched off before the restore guards against this deletion, but it occurs even with idle cleanup off.